**Getting a schema for a `List<Book>` in Java**

To have Claude return a list of books through structured outputs with the Java SDK, declare the list as a class field, for example a `books` field of type `List<Book>` in a `BookList` class. Schema derivation works there because class metadata preserves the generic types of fields. The same type on a local variable gives no valid JSON schema, since the generic information is lost in that scope. Java's name for this loss is generic type erasure.